# Worked example: migrating a small service to Anthropic Python SDK v1

A developer maintains an internal service on a `0.x` release of the Anthropic Python SDK. The team uses Claude Code but has never run a type checker.

She begins by installing version 1, with a range that stays below version 2:

```sh
pip install --upgrade "anthropic>=1,<2"
```

Before changing any code, she runs `pyright` on the project. `mypy` would serve equally well. With the new package installed, a type checker marks almost every v1 breaking change as an error, so its output gives her a checklist even though type checking is not part of her usual routine.

Next she opens the project in Claude Code and runs `/claude-api upgrade python`. For Claude Code users this is the fastest way through the migration: Claude Code makes the edits, and the developer reviews the diff.

While reviewing, she pays attention to the file that configures the client, because it builds a timeout from `httpx`. Version 1 uses `httpx2`, and objects of this kind must now come from that package. She confirms that the file ends up like this:

```python
import httpx2 as httpx
from anthropic import Anthropic

client = Anthropic(timeout=httpx.Timeout(60.0, connect=5.0))
```

Only the import line differs from the `0.x` version, which read `import httpx`. She finishes by running `pyright` again and comparing the result with her first list. Since the checker catches almost everything and not everything, she also reads the rest of the diff line by line.